An irrigation advisor for vineyards has an in-app tool that returns a link to each field's sensor report, with an API key in the query string. Links from this tool without a key open fine, but the ones with a key return `url_not_allowed`.

The web fetch tool on the Claude API runs an extra check on URLs that appear to contain a credential, such as an API key or a password. It refuses them unless the credential appears in the system prompt or in the text of a user message. A credential seen only in a tool result does not count, even though client-side tool results are normally an allowed source of URLs.

To fetch the report, the application includes the full URL in a user message:

```json
{
  "role": "user",
  "content": "Summarize soil moisture from https://example.com/fields/12/report?api_key=abc123"
}
```

The address and its credential now both come from user text.